Code intelligence for Swift projects can be added to Claude Code by integrating Apple's Swift language server, which is called SourceKit-LSP. A developer who writes Swift with Claude Code and wants that integration can find it in the Claude plugin marketplace, where the plugin that provides it is listed under the name Swift LSP.